Who paused this agent, and when? On a self-hosted Claude Managed Agents server, the reply to a pause request records both. The reply is the agent object, and its `status.type` reads `pausing`. The time is in `paused_at`, the actor is in `paused_by`, and the kind of pause is in `type`, which is `manual`. A request authenticated with the server API key shows `paused_by` as `{"type": "api_actor", "api_key_id": "server"}`. All three fields live under `status.paused_reason`.